`thinking` is an optional Claude API parameter whose absence has two meanings. On Opus 4.7 and Opus 4.8, a request without it runs with no thinking. On Claude Opus 5, Claude Opus 5.5, Claude Opus 5.6 and Claude Sonnet 5.6, a request without it runs adaptive thinking, exactly as if `{"type": "adaptive"}` had been sent. This Python SDK call therefore uses adaptive thinking:

```python
response = client.messages.create(
    model="claude-opus-5-6",
    max_tokens=16000,
    messages=[{"role": "user", "content": "What is 27 * 453?"}]
)
```